**Comparing the discounts and credits described for Claude Startups**

Anthropic's page for Claude Startups, its program for early-stage founders, cites two dollar figures. They come through different channels, and both are ceilings rather than fixed amounts.

| | Discounts and credits from other companies | Additional API credits |
|---|---|---|
| Amount | Worth up to $45,000 | Up to $100K |
| Channel | Companies building with Claude | Claimed through the startup's VC (venture capital investor) |
| Who | Claude Startups members can access them | A startup "may be eligible" |

The $45,000 figure covers discounts and credits that come from companies building with Claude. The $100K figure refers to API credits, and Anthropic words it conditionally: a startup may be eligible, and the claim goes through its VC.

Offers from other companies reach members through the Claude Startup Stack. The Stack gathers offers from AI-native companies building on Claude in five areas: sales, design, data, meetings, and engineering. Each one is redeemed with a code in the Claude Console.

A restriction governs where Claude Startups credits can be spent. They apply to the first-party Claude API, meaning Anthropic's own API, through Claude Console. AWS, Google Cloud, Azure, and other third-party platforms are excluded, so a member cannot use Claude Startups credits on any of them.